A weather assistant that exposes `get_weather` to Claude, needs nobody's sign-off, keeps no custom log and always executes what Claude requests has no reason to hand-write its loop on the Messages API. The default for such an agent is the beta tool runner in the Claude SDKs. The answer changes if the assistant later needs a person to approve calls, custom logging, conditional execution, or async tools (slow calls acknowledged at once with `status: "running"`). Those are the exceptions, and each one points to the manual agentic loop.